Four native platforms have an AI Companion controller in the Zoom Meeting SDK, while Web support is limited and settings-based, according to the partner-built Zoom plugin for Claude in Anthropic's knowledge-work-plugins repository. A developer checking AI Companion status in an embedded meeting therefore looks for a platform-specific name. On macOS it is `ZoomSDKMeetingAICompanionController`, and on Windows it is `IMeetingAICompanionController`. An iOS app uses `MobileRTCAICompanionController`, and an Android app uses `InMeetingAICompanionController`.